**Approval of review responses in review-reputation**

The review-reputation skill in Anthropic's Small Business plugin sets an approval rule for public review responses. Claude is told to show each draft next to the review it answers and to get the owner's yes on that specific draft before posting it. Approvals happen one at a time. The skill rules out batch approval on the grounds that approving eight public responses together is how the wrong one goes live.